For months, a developer's internal dashboard grabbed the very first item her agent emitted and treated it as the run's metadata. After a colleague added a startup hook, the dashboard began recording the wrong object.

Her assumption about ordering was the bug. In the Claude Agent SDK, session metadata comes in the `SystemMessage` whose `subtype` is `"init"`, and that message does not always lead the stream. When a `SessionStart` or `Setup` hook runs during session startup, the lifecycle messages for that hook arrive ahead of `init`. The fix is to recognize the message by its type and subtype instead of by its position. In Python:

```python
from claude_agent_sdk import query, SystemMessage

async def main():
    async for message in query(prompt="Summarize this project"):
        if isinstance(message, SystemMessage) and message.subtype == "init":
            print("Session metadata received")
```

This check holds whether or not hook messages came first.